The Linear integration is an optional feature of Anthropic's Deal Desk workshop on Claude Managed Agents. With it, the coordinator agent can read open diligence issues from Linear over MCP, while the end user's Linear token is held in a Vault. Enabling it takes five steps:

1. Fill `LINEAR_API_KEY` and `LINEAR_TEAM_ID` in `.env`.
2. Run `./bin/seed-linear.sh` to create some fictional diligence issues.
3. Create a Vault holding the same token.
4. Set `VAULT_ID`.
5. Toggle "MCP" on in the New Session modal.